**Q: PaidSync plugin: how many skills, and covering what?**

Eleven. The PaidSync plugin in the Claude marketplace packages these skills, each aimed at a particular paid-advertising job:

1. A start-here guide
2. Search terms cleanup
3. Meta audit
4. Creative fatigue
5. Campaign check
6. Tracking health
7. Waste across channels
8. What needs attention
9. Results recap
10. Budget pacing
11. Competitor ads

Two of them center on Meta accounts: the audit and the creative fatigue skill. The campaign check, by contrast, applies on any platform. Claude's access to the ad accounts themselves comes from the PaidSync connector bundled in the same plugin.